Off-season, a summer-camp registration site shuts down most of its servers, including the one that receives Anthropic's alerts about its encryption keys. The developer wants the alerts paused for three weeks with the registration kept.

An organization webhook endpoint (beta, Claude API) has a `state` field for this. Send an update through the Admin API:

```
POST /v1/organizations/webhooks/{webhook_endpoint_id}
anthropic-beta: webhooks-2026-10-07

{"state": "disabled"}
```

Deleting the endpoint would also stop deliveries. When the server returns, the same request with `{"state": "enabled"}` resumes them, and it works equally well if Anthropic was the one that disabled the endpoint.

Pausing holds nothing for later. Anthropic skips events for a disabled endpoint and never sends them afterward, so a key failure during those three weeks produces no late alert. After re-enabling, the developer catches up on missed events by listing the keys and validating each one.